**Key Columns and Sample Queries**

Key Columns and Sample Queries are two of the fields that the data-context-extractor skill asks for when a warehouse table is documented in a generated data analysis skill. Key Columns takes the form of a table giving each column's name, type, description and notes. Sample Queries covers 2-3 common query patterns. The skill that sets these standards is part of the data plugin in Anthropic's anthropics/knowledge-work-plugins repository.